`vsql-extension-builder` is a skill in the VillageSQL Skills plugin for Claude. According to its marketplace listing, it builds production-quality extensions for VillageSQL (MySQL with extensions) end-to-end, using a structured workflow of 7 phases. The listing calls that workflow persona-driven, meaning that specialized roles own distinct phases. An extension built with the skill consists of custom SQL functions or custom types.